A QA lead has watched one loud opinion in a group chat color how everyone else rates a new tool, and he wants his testers to reach their own conclusions. bolt.new faced the same risk during early access to Claude Opus 4.6. As Anthropic's February 9, 2026 article described it, bolt.new set up a dedicated Slack channel and deliberately avoided sharing impressions early so testers wouldn't bias each other. It paired hands-on stress testing with its automated eval platform, which tests build quality, bug fixing, codebase understanding and design aesthetics. By the end of the first day, the team had a shared doc full of deployed test apps and specific observations.